A policy analyst keeps a browser open beside Claude Desktop. Whenever he needs recent news on a topic, he looks it up himself and pastes the results into the conversation, because Claude does not go looking online on its own.

His agency uses Claude for Government, where the **Web search** setting is off by default. The setting lets Claude search the web, and it applies to both Claude Desktop and Claude Code. A tenant administrator or organization owner changes it: open the **Config** page in the admin portal, choose the **Integrations** category, and turn on **Web search**. Turning it on asks the administrator to acknowledge a short description of how search works. The analyst should then expect to approve each search, because the companion setting **Require approval for each search** is on by default.